**Q: I always thought misuse scanning applied to all Claude Platform traffic with no exceptions, and that it got logged somewhere I could read. Still true?**

Both parts need adjusting. Automated safety monitoring checks prompts and responses for misuse in every workspace with Anthropic-managed storage or Enterprise Frontier Safeguards, Anthropic's option for bringing your own storage and doing your own review. There is one exception: workspaces on Legacy Zero Data Retention (ZDR) aren't checked.

As for logging, the scan produces no `anthropic_access` event. Those events come from Access Transparency and mark a person at Anthropic viewing your data. The monitoring step is fully automated, and no person sees your content during it.